JSON, or another structured format, is the recommended way to store structured state for a long-running Claude agent, such as test results or task status. A structured format makes the schema requirements explicit to Claude. General progress and context are handled differently: freeform, unstructured text works well for them, for example notes in a file named `progress.txt`.